Before launching a homework helper for astronomy students, a developer wants to predict how much of each prompt is reused under the app's everyday events. The app uses prompt caching in the Claude Messages API with four breakpoints, which are `"cache_control": {"type": "ephemeral"}` markers. In order, they close the tool definitions, the instructions, the RAG documents (retrieved course readings) and the conversation. Reuse depends on what changed:

- A student asks a follow-up, and nothing earlier is altered: all four segments are reused.
- The readings are updated while tools and instructions stay the same: the first two segments are reused.
- The conversation is changed while tools, instructions and readings stay the same: the first three segments are reused.

All three outcomes come from one rule. A change invalidates its own segment and all later ones, and earlier segments remain valid.